Porting a hotel concierge prototype to Ruby, a developer types `AnthropicGoogleCloud` from memory of the Python version and finds nothing by that name. Her colleagues rebuilding other pieces of the hotel system in other languages hit the same wall.

`AnthropicGoogleCloud` is the SDK client for Claude Models on Google Cloud (Anthropic managed). It is in beta, and it resolves Google credentials and builds the base URL from the project, location, and workspace ID. Six languages expose it under a name of their own:

| Language | Name |
| --- | --- |
| Ruby | `Anthropic::GoogleCloudClient` |
| PHP | `Anthropic\GoogleCloud\Client` |
| Java | `GoogleCloudBackend` |
| C# | `AnthropicGoogleCloudClient` |
| Go | `googlecloud.NewClient()` |
| Rust | `google_cloud::Client` |

For the concierge, the class to use is `Anthropic::GoogleCloudClient`, available after `gem install anthropic googleauth`.